A `try-catch` block alone will not reveal that a tool failed in a Kotlin client for the Model Context Protocol (MCP), because a failing tool answers normally with a flag set rather than throwing. To notice the failure, the client inspects each result that comes back from `callTool`, and to let Claude know, it marks the matching tool result block as an error. The property to read is `result.isError`, and the builder call that forwards it is `isError(true)`:

```kotlin
val result = mcp.callTool(
    name = toolUse.name(),
    arguments = toolArgs ?: emptyMap(),
)

// on the ToolResultBlockParam builder
.apply { if (result.isError == true) isError(true) }
```